Diego is a computer science student with a capstone project that first creates Zoom meetings from a script and later embeds a meeting inside a web page. His budget is small, so he asks whether the Zoom login he already has is enough to start.

For initial development it is, according to the Zoom plugin's testing guide in Anthropic's knowledge-work-plugins repository. The guide's first test-account option is the developer account, which means using your own Zoom account and creating test meetings manually.

The plan tier matters. The guide says the free tier works for basic API testing, which covers Diego's early scripting. A Pro account is needed for SDK testing, so he will have to be on Pro before he tests the embedded meeting. He can begin on the free tier and plan the upgrade for that second phase.